# Reading a Zoom RTMS stop reason by who or what caused it

When a Zoom RTMS media stream ends, the `RTMS_STOP_REASON` enum says why. According to the Zoom plugin's RTMS data types reference (`anthropics/knowledge-work-plugins`), it spans 0 `UNDEFINED` through 26, and the named reasons begin with `STOP_BC_`. The table sorts them by cause and drops that prefix.

| Cause | Values |
|---|---|
| Host | 1 HOST_TRIGGERED, 4 USER_EJECTED, 5 HOST_DISABLED_APP |
| User | 2 USER_TRIGGERED, 3 USER_LEFT |
| Meeting or stream | 6 MEETING_ENDED, 7 STREAM_CANCELED, 8 STREAM_REVOKED (delete assets) |
| App availability | 9 ALL_APPS_DISABLED, 23 ADMIN_DISABLED_APP |
| Receiver | 20 RECEIVER_REQUEST_CLOSE |
| Error or exit | 10 INTERNAL_EXCEPTION, 17 EXIT_SIGNAL, 18 AUTHENTICATION_FAILURE |
| Timeout | 11 CONNECTION_TIMEOUT, 19 AWAIT_RECONNECTION_TIMEOUT, 24 KEEP_ALIVE_TIMEOUT |
| Interrupted connection | 12 instance, 13 signal, 14 data |
| Abnormal close | 15 signal, 16 data |
| Zoom Contact Center (ZCC) | 21 CUSTOMER_DISCONNECTED, 22 AGENT_DISCONNECTED, 25 MANUAL_API_TRIGGERED |
| Queue | 26 STREAMING_NOT_SUPPORTED |

A few readings show how the table works. A 24 means that three keep-alive requests, the server's heartbeat pings, were missed. A 25 points to the ZCC Voice API as the trigger of the stop, and a 26 says that the queue does not support streaming. For 21 and 22, the difference is which Contact Center party disconnected: the customer or the agent. An app disabled by the host gives 5, while one disabled by an admin gives 23.